**Worked example: a screenshot assistant moves from Claude Opus 4.6 to Claude Opus 5.6**

A team runs an assistant on Claude Opus 4.6 through the Messages API. Users upload screenshots, the assistant returns the coordinates of interface elements, and it is made to emit status messages during long jobs. The team works out what the move to Claude Opus 5.6 (`claude-opus-5-6`) requires.

They begin with the cost estimate. Claude Opus 5.6 costs less per token than Claude Opus 4.6, yet identical text can take more tokens. The team therefore stops reusing its old token counts and leaves room for larger ones in both its limits and its forecasts.

Images come next. Because the requests carry screenshots, two things get rechecked on Claude Opus 5.6: what the requests cost, and the coordinates that come back.

Then the team turns to the status messages. The forced status messages are removed, and progress updates take their place.

These three items are tied to the starting model. They apply to migrations from Claude Opus 4.6, Opus 4.5 and Opus 4.1, so a sister team on Claude Opus 4.5 would do the same work.

The remaining work would be needed from any starting model. The team tries several effort levels on a sample of real screenshots, reconsiders the output token limit, and rereads its prompts. All of this runs in a development environment, and production traffic is switched only after that testing is complete.